Priya sells handmade candles through several online channels and works with social media promoters who earn a cut of her TikTok Shop sales. She already uses Claude for much of her daily work and wonders whether her shop and her promoter relationships could be handled there too.

The Claude marketplace lists a plugin aimed at this: AfterShip Channels for TikTok Shop. Its tagline is "List, sync & grow your TikTok Shop business". According to its listing, the plugin brings two kinds of work into Claude: multi-channel commerce, meaning selling across more than one channel, and affiliate operations, meaning promotion through partners such as creators and influencers. To install it, Priya would open the page at claude.com/marketplace/plugins/aftership-channels-for-tiktok-shop and choose "Add to Claude".